**Repeated calls after an unpause**

A repeated call is an interrupted tool call that executes a second time. On a self-hosted Claude Managed Agents server, it can happen once the agent is unpaused and the session receives its next message, and the call runs in a sandbox with the same `/workspace`. Archiving the session prevents the repeat, although archiving can't be undone and the session can lose `/workspace`.